The client SDK handles delivery mechanics in the Model Context Protocol (MCP) Events extension. SEP-3415 (created 2026-10-05, for protocol revision `2026-07-28` and later) assigns it two jobs: picking the delivery mode, from poll (`events/poll`), push (`events/stream`) and webhook (`events/subscribe`) as the event type allows, and running the loop for that mode. What reaches the model is limited to the events that arrive.